**I assumed the Sprinto plugin's vendor support was just a single "add vendors" tool. Is that all there is?**

There is more than one. Besides `action__ADD_VENDORS`, the Sprinto plugin's listing in the Claude marketplace shows `action__ADD_VENDOR_DOCUMENTS`, named for adding vendor documents, and `action__ADD_VULNERABILITY_SCANNING_PROVIDERS`, named for adding providers of vulnerability scanning. Note the spelling difference if you are matching tool names: the first uses the plural `VENDORS`, while the documents tool uses the singular `VENDOR`. Vendors are among the areas the listing says Sprinto helps authorized organization users manage, together with audits, controls, risks, people, policies, tasks and evidence.